Claude Code appeared in a live demonstration during the Anthropic and Box webinar "AI agents in the Enterprise." The webinar's description billed the demo as "an exclusive first look" and called Claude Code Anthropic's first agent product. At the time of the webinar, Claude Code was in research preview. The listed topics included a "Live demonstration of Claude Code and agent capabilities."